**I'm new to Claude Managed Agents. When I get `session.status_idle`, does that mean the agent is done and I can just send my next message?**

Sometimes, but idle covers three situations. The event says the agent has stopped working and awaits input, and the reason can be any of these:

1. It is waiting for a `user.message` to continue.
2. It is blocked on a tool response from you, either a `user.custom_tool_result` (the output of a custom tool call) or a `user.tool_confirmation` (your approval or denial of a call that paused).
3. It paused because the session's budget cap was reached.

The event has a `stop_reason` attached that tells why the agent stopped. Read it before choosing a reply: `requires_action`, for instance, marks the case of being blocked on tool events.